**Reading `stop_details` on each `session.status_idle` event**

`session.status_idle` is the only event that reports a refusal in a Claude Managed Agents session with async tools. Check whether `stop_details.type` is `refusal` on every idle, `requires_action` included, and read `session.error` events. Refusals and errors can stop the agent while its scripts stay open. Runtime accrues as they work, and can accrue while the server pauses them over a lot of unread output; `user.interrupt` ends them. An idle might never come, so a quiet `running` session can need a `user.message` or `user.interrupt`.

```python
if event.type == "session.status_idle" and event.stop_details:
    print(f"Stopped early: {event.stop_details.type}")  # Python
```